An orchestra's IT contractor asks for the access rules on a rehearsal-scheduling extension for Claude and finds no company-wide entry at all. He needs to tell the management what availability currently applies.

In the Plugins API for Claude Enterprise, a missing organization-wide installation setting means the plugin inherits from its marketplace, the collection that holds it. Every plugin in an organization marketplace without its own setting takes the marketplace's `default_installation_preference` as its organization-wide value. If that default was never set, it is `not_available`. The Python SDK fetches the marketplace that carries the field:

```python
client = anthropic.Anthropic()

marketplace = client.organization.plugin_marketplaces.retrieve(
    "marketplace_01Lp8uM5qS1yG6tV3aW4kQ7r"
)
```

The call needs an Enterprise Admin API key with `read:plugins`. For a member's personal marketplace, `default_installation_preference` is `null`, so code that reads the field across all marketplaces has to accept that value.